**Q: If our corporate launcher is broken, will Claude Desktop on 3P just start Claude Code directly so people can keep working?**

No. Once your organization has turned on the launcher and named it for Code sessions, a session doesn't start at all if Claude Desktop on 3P can't use that launcher. A corporate launcher is the program your organization uses to start Claude Code, enabled with `claudeCodeProcessWrapperEnabled` set to `true` in Claude Desktop's configuration and named with `processWrapper` or `CLAUDE_CODE_PROCESS_WRAPPER` in Claude Code's managed settings.

When sessions stop starting, look at the launcher file and its value, the Claude Code version it runs, and, over SSH, the checks on the host. Sessions on a Windows device itself, in WSL, and on a Windows host over SSH start without a launcher.